Analysts who use Mei's data-cleaning tool keep asking for two dropdowns: one to swap the model partway through a conversation, and one to change how much the agent may do without asking. Today either change means starting a new conversation.

Both dropdowns map to methods of the `Query` object in the TypeScript Agent SDK. `setModel()` changes the model and `setPermissionMode()` changes the permission mode. Each is only available in streaming input mode.

```typescript
// q is the Query for a session in streaming input mode
await q.setPermissionMode("auto");
await q.setModel("default"); // same effect as q.setModel(undefined)
```

For a "Reset" entry, Mei passes `undefined` or the string `"default"` to `setModel()`, which returns the session to Claude Code's default model. The two dropdowns can affect each other: a session in `auto` mode changes to `default` mode if the new model doesn't support auto mode.